**Q: Our GKE Standard cluster uses Calico. I assumed Claude Managed Agents sandboxes need Dataplane V2, so do we have to rebuild?**

Calico is enough for the basic requirement. A GKE cluster that runs Claude Managed Agents sandboxes must enforce NetworkPolicy, and there are two ways to meet that: Dataplane V2, which Autopilot has, or Calico on a Standard cluster.

One feature is the exception. The `cma-sandboxes` Helm chart, which installs the sandboxes, has an optional hostname egress mode, and that mode needs Dataplane V2. Your Calico cluster can run the sandboxes as it is, but it cannot use hostname egress mode. If you want that mode, use a cluster with Dataplane V2.